A small studio runs a game-dialogue agent on one host with Docker Compose. The developer edits the server's settings, restarts it, sees the command finish without complaint and goes to lunch. On his return, nothing is answering requests.

With a self-hosted Claude Managed Agents server on Docker Compose, the restart command succeeds even if the server can't start. A clean exit therefore proves nothing, and applying a change to `compose.config.yaml` takes two steps. From the directory that holds the file, he runs:

```bash
docker compose restart cma-server
docker compose ps cma-server
```

The first command restarts the server so that it picks up the edited settings file. The second reports its state, and he needs to see `healthy` in that output before treating the change as applied.